`/math-proof:solo`, a skill in Anthropic's math-proof plugin for Claude Code, can resume an interrupted run. If `notes.md` already exists in the run directory DIR and `DIR/problem.md` matches the problem given, ignoring whitespace and line endings, Claude is told to continue from the last recorded point instead of starting over. If DIR holds a different problem, or the notes and `proof.md` record the solution as complete, Claude stops and points out that `DIR=<another directory>` starts fresh.